**Turning off automatic compaction**

Claude Code compacts a conversation on its own by default when the context nears the auto-compact window, the threshold for how full context may get. To stop that, open `/config` and toggle **Auto-compact**, which saves the change to your user settings (`~/.claude/settings.json`). You can also write the value yourself in a user, project, local or managed settings file. Either way the key involved is the Boolean `autoCompactEnabled`, whose default is `true`:

```json
{"autoCompactEnabled": false}
```